**When an MCP extension needs a new identifier**

Renaming or deleting a field, switching a field's type, changing what existing behavior means, or introducing a new required field can each make a compliant implementation of a Model Context Protocol (MCP) extension fail or act incorrectly. An author making any modification with that effect cannot keep the old identifier and MUST publish under a new one:

```
io.modelcontextprotocol/oauth-client-credentials
io.modelcontextprotocol/oauth-client-credentials-v2
```

SEP-2133, created 2025-01-21 and now Final, set this rule and called such modifications breaking changes.